Knowing a field from a cURL request, or a method from another language's SDK, does not establish its form in Go for Claude Managed Agents. Go identifiers such as `OfBetaManagedAgentsAgent` are specific to the Anthropic Go SDK, and that one even differs by release: 2.16.0 and earlier call it `OfBetaManagedAgentsAgents`. When a class, method, namespace, field or behavior is uncertain, extrapolation is the wrong move. The answer should be taken from the relevant documentation page or from the Go SDK repository.